**We won't have time to migrate off `org:billing_attribution` this quarter. What are the gotchas while we keep using it?**

Two rules apply to that deprecated scope in Linked billing, the beta Claude Platform OAuth feature through which customers pay for Claude usage from their own Claude organization.

* **Request it alone.** A pushed authorization request, the request to `auth.claude.com` that names the scopes you want, gets `invalid_scope` if it pairs `org:billing_attribution` with `billing:attribution` or `offline_access`.
* **Treat removal as permanent.** Once you remove it on the app's **Permissions** tab in the Claude Console, you can't add it back.

Also keep operator-only authentication on. Customers who approved only this scope have no token of their own, so turning it off stops billing them.